**Can I undo a `tool_removal` of the wait tool without editing old messages?**

Yes, by appending. Add this `system` message at the end of `messages` in your Messages API request, after the last `user` message:

```json
{
  "role": "system",
  "content": [
    {
      "type": "tool_addition",
      "tool": { "type": "tool_reference", "name": "wait" }
    }
  ]
}
```

The block is only a pointer to the wait tool's entry in `tools`, so leave that entry in place. A `tool_addition` block can't define the wait tool on its own. This fixes `must leave the wait tool available after its last message` when a `tool_removal` block was the cause; a custom tool named `wait` that replaced the wait tool needs a separate fix.